**I installed an MCP tunnel for Claude Enterprise with Helm and I suspect the proxy is the problem. Which log has its errors when a new pod is starting? And does editing a setting take effect by itself?**

Proxy errors, such as `no route for host` or `refused inner TLS handshake`, are written to the proxy's log. On a Helm install, startup errors from a new pod show up in that pod's `check` container, so read that container's log when the trouble comes at startup.

Editing is only half the job. After you change a setting to fix a proxy error, apply the change.